Halfway through removing a departed rider's record from Claude Platform, a bike-rental company's job gets a server error back. Nobody can tell whether the record is gone, and the on-call engineer is hesitant to run the job again.

Running it again is the correct move. The record is a user profile, the entry with a `uprof_` ID kept for each end customer, and a `DELETE /v1/user_profiles/{id}` that returns a server error should be retried. The retry's result settles the question:

- A response that repeats the ID with `"type": "user_profile_deleted"` is a successful delete.
- A `404` means the first delete went through despite the error.

The Python SDK call, which prints the echoed ID on success:

```python
client = anthropic.Anthropic()

deleted = client.user_profiles.delete(profile_id)

print(deleted.id)
```

The job should count a `404` on a retry as done.